**What counts as proof that caching works?**

*Writing a launch checklist for our Claude API feature. For prompt caching I put "confirm markers present in request builder." Good enough? And what do we do if it regresses later?*

Change that item to "confirm cache reads in response usage data." Reading the code shows what you intended, while usage shows whether calls really read from the cache. Correct-looking `cache_control` markers can still miss, since a change to the model, tools or a request setting, or an edit to sent history, can restart the cache. For regressions, add a second item: if cache reads fall and you can't see a cause, use Cache Diagnostics, which shows what changed.